# Design Note: Modeling the RBAC Group Members Response

This note covers how a client can represent the result of List RBAC Group Members, a Claude API endpoint in the RBAC Groups API. That API is limited to Claude Enterprise organizations.

A sample 200 response has this shape:

```json
{
  "data": [
    {
      "created_at": "2024-10-30T23:58:27.427722Z",
      "email": "user@example.com",
      "rbac_group_id": "rbac_group_012rppKaSVsmTo6NqRDXQXNF",
      "type": "rbac_group_member",
      "user_id": "user_01WxYzAbCdEfGhJkMnPqRsTu"
    }
  ],
  "has_more": false,
  "next_page": "eyJjdXJzb3IiOiAicmJhY19ncm91cF8wMSJ9"
}
```

**The envelope.** The outer object needs three fields. Model `data` as a list of `RBACGroupMember` objects and `has_more` as a boolean. Model `next_page` as a nullable string, because it may be a string or null.

**The member record.** The sample member carries `created_at`, `email`, `rbac_group_id`, `type` and `user_id`. The `created_at` value is a timestamp, and `type` reads `rbac_group_member`. Since the sample record includes both a group ID and a user ID, rows gathered from several groups can be stored together and still traced to the group they came from.

**Telling the IDs apart.** In the sample, the group identifier starts with `rbac_group_` and the user identifier starts with `user_`, which helps when reading logs or stored rows.

**Stopping condition.** The sample pairs `has_more: false` with a non-null `next_page`. A client should read `has_more`, which states whether more results exist in the requested page direction, when deciding whether to request another page.